A doctoral student in public health has a literature review chapter due and a folder of scattered bookmarks. She wants one way to find published studies on her topic and then line them up by method, result, limitation and dataset.

SciSpace, a plugin listed in the Claude marketplace, covers both steps. Its listing describes it in one line: "Search 280M+ research papers for literature reviews, then build evidence tables with AI columns for methods, results, limitations and datasets." An evidence table is a grid with studies as rows and their features as columns, and in SciSpace those added columns are AI-generated.

She adds the plugin from the listing's "Add to Claude" link, asks for papers on her topic, and then asks for columns on methods, results, limitations and datasets.